Have the setup run ready to go before you wipe a Claude Enterprise MCP tunnel's setup-created certificate authority (CA): the removal is permanent, and server certificate renewal is impossible until setup passes. On Docker Compose, two files are removed from the deployment directory:

```bash
sudo rm data/ca.crt data/ca.key
```

On Helm, with the default install name `mcp-tunnel`, the CA entries are cleared from the Secret:

```bash
kubectl -n mcp-tunnel patch secret mcp-tunnel \
  -p '{"data":{"ca.crt":null,"ca.key":null,"ca-pending.crt":null,"ca-pending.key":null}}'
```

This step is called **Delete the stored CA**, and setup follows it immediately.